**Q: I've been assuming that every user event in the Zoom Video SDK for Linux hands me the user helper along with a list of users. Can I give all five handlers the same signature?**

No, the five user callbacks of `IZoomVideoSDKDelegate`, the session event interface, come in three shapes. The Linux API reference in the partner-built Zoom plugin gives `onUserJoin` and `onUserLeave` an `IZoomVideoSDKUserHelper*` (the user management helper) plus an `IVideoSDKVector<IZoomVideoSDKUser*>*` list. `onUserHostChanged` keeps the helper but passes one `IZoomVideoSDKUser*` in place of a list. `onUserManagerChanged` and `onUserNameChanged` have no helper and receive only the user.

```cpp
virtual void onUserJoin(IZoomVideoSDKUserHelper* pUserHelper,
                       IVideoSDKVector<IZoomVideoSDKUser*>* userList) = 0;
virtual void onUserLeave(IZoomVideoSDKUserHelper* pUserHelper,
                        IVideoSDKVector<IZoomVideoSDKUser*>* userList) = 0;
virtual void onUserHostChanged(IZoomVideoSDKUserHelper* pUserHelper,
                              IZoomVideoSDKUser* pUser) = 0;
virtual void onUserManagerChanged(IZoomVideoSDKUser* pUser) = 0;
virtual void onUserNameChanged(IZoomVideoSDKUser* pUser) = 0;
```